The "Adversity Principle" of the scientific-problem-selection skill, part of Anthropic's Bio-Research plugin, makes two claims about crises in research. Crises are inevitable, so scientists should not be surprised by them. Crises are also opportune, so scientists should not waste them. The strategy that the skill draws from these claims is to fix the problem and upgrade the project simultaneously.